**Our agent loop runs a tool as soon as it spots a call in the response content. Fine on Claude Sonnet 5.6 with strict tools?**

Not without one check first. For strict tool use and structured outputs on Claude Sonnet 5.6, the stop reason decides whether the content is usable, so read it before anything else. Run tool calls only when the stop reason is `tool_use`, and accept a JSON output only when it is `end_turn`. Two related tasks belong in the same change. Move to the latest version of your SDK, and add retries for 429 and 529 errors, because the Claude API can return them when it compiles a JSON output schema.